# Decision Guide: Does a Diligence Finding Go to closing-checklist?

The diligence-issue-extraction skill in Anthropic's claude-for-legal corporate-legal plugin extracts issues from an M&A data room. It passes any finding that implies a discrete pre-closing action to the plugin's closing-checklist skill, whether or not the finding is labeled "consent." These questions follow the five kinds of action the handoff covers.

**Is a shareholder vote or other corporate approval needed to close?** Hand it off. The skill lists §280G cleansing votes, required stockholder consents, required board resolutions, appraisal-rights notice periods and conversion mechanics. For these items Claude is told to characterize four things: the action, the approval threshold, the statutory or charter source, and the timing constraint.

**Is a regulatory filing or approval involved?** Hand it off. This covers HSR, CFIUS, foreign-investment review and sector-specific approvals flagged during extraction.

**Must a counterparty consent?** Change-of-control, anti-assignment and MFN-triggering (most favored nation) consents all go to the checklist.

**Is there a release, termination or pay-off?** Employment releases tied to a change of control, payoff letters and lien releases qualify.

**Did extraction surface escrow or holdback mechanics?** An indemnity escrow, an R&W (reps and warranties) insurance deliverable, or a holdback tied to a specific issue is handed off too.

**Is the answer unclear?** A finding may sit in a gray zone, where it might need a closing action or might be a post-closing covenant. The skill tells Claude to hand it off with a flag, because closing-checklist can drop the item if the purchase agreement says otherwise. The skill gives its reasoning in one line: "Under-handoff is a one-way door; over-handoff is corrected in review."